**Tabletop exercise: the bucket for an Enterprise Frontier Safeguards workspace stops working**

In this scenario, a team runs a Claude Platform on AWS workspace with Enterprise Frontier Safeguards (EFS, in beta), which requires a customer-owned bucket. On Tuesday morning an engineer notices that the bucket has stopped working. Four responses are proposed.

**Proposal 1: repair the bucket and report it later.** This delays a report that should be immediate. Anthropic can't write data to the bucket during the failure, and about 1 day after that data was sent, it deletes whatever it hasn't recovered. The team should tell its Anthropic account team as soon as it notices.

**Proposal 2: empty the Safety Case and Transcript storage setting for now.** That setting determines where Anthropic sends the Transcripts and Safety Cases that the team reads. After a bucket is saved there, it can't be cleared while the workspace is on EFS. EFS needs a bucket in that setting even where the Claude Console marks it as optional. At setup, an empty value might fail the save or leave Anthropic Human Review on.

**Proposal 3: move the workspace to a spare bucket.** The team asks its Anthropic account team before moving to another bucket. A related rule covers setup: if the Console refuses a bucket, contact the account team before connecting a different one. The account team is also the contact when the Console hides the **Enterprise Frontier Safeguards** card, or when **Safety Case and Transcript storage** is missing before a save. A card marked **Ineligible** explains itself in the badge's tooltip.

**Proposal 4: delete the storage destination and start over.** The destination can't be deleted. Once a workspace uses a bucket, the bucket is tied to the organization, and the team should treat that tie as permanent.